**Q: I'm in the middle of a big refactor with lots of uncommitted changes. My understanding is that the Claude Code Setup plugin only looks at my project and doesn't edit anything. Have I got that right?**

Yes. According to its marketplace listing on claude.com, the Claude Code Setup plugin operates in read-only mode, which means it provides recommendations without modifying your files. It reads things like package.json, language files and the directory structure to work out what kind of project you have. What you get back is a set of suggested Claude Code automations, drawn from MCP servers, skills, hooks, subagents and slash commands.